**To erase encrypted media, Anthropic's role would need to decrypt it, right? I was about to grant `kms:Decrypt` to the erasure role in our EFS bucket.**

Don't add it. In Enterprise Frontier Safeguards (EFS, in beta) customer-owned storage on Amazon S3, the IAM role ending in `media-erasure` has no permissions at all on the bucket's KMS key, and it's the only one of the seven roles in that position. It lists `media/` and permanently deletes object versions under that prefix (and does the same under `safeguards-data/media/`), and nothing else.

Granting the extra permission would also modify a role after creation. Anthropic's checks fail if they find any change to the roles, the bucket, its bucket policy or its KMS key's policy, apart from setting `ReviewExpiryDays`.